**Q: How much more qualitative research can Pacific Community Ventures do now that it uses Claude?**

Anthropic's customer case study puts it at 10x or more. Pacific Community Ventures (PCV), a mission-driven community lender that backs small business owners, now works at 10x or more its old scale across its qualitative research, with the same small team. The clearest single example is a nationwide worker voice survey that reached close to 300 workers, compared with a 12-person focus group the team had run over several weeks two years earlier. The case study presents that survey as one reflection of a broader shift, so the 10x figure describes PCV's qualitative research as a whole. PCV runs these surveys through AIKKA, its voice survey tool, on Claude Opus through the API.